**Q: I'm new to the Claude Agent SDK in TypeScript. I assumed the shell commands my agent runs are sandboxed automatically. Is that right?**

No, sandboxing is off until you turn it on. The TypeScript Agent SDK takes a `SandboxSettings` object as the `sandbox` option of `query()`, and its `enabled` field defaults to `false`. Set `enabled: true` to run commands in sandbox mode. The same object is where you configure network restrictions programmatically, through its `network` field.

```typescript
import { query } from "@anthropic-ai/claude-agent-sdk";

for await (const message of query({
  prompt: "Run the test suite",
  options: { sandbox: { enabled: true } }
})) {
  console.log(message);
}
```

The sandbox depends on platform support, and by default the session stops at startup if an enabled sandbox fails its startup check.